A `https://claude.ai/code/new` link normally opens a prefilled new Claude Code session page in the Claude app for iOS or Android. If the app isn't installed, the link opens in the browser instead. The browser reads the prefill parameters for claude.ai/code and ignores three of the mobile parameters: `branch`, `mode`, and `model`. With the link below, a person without the app doesn't get Plan mode selected from `mode=plan`.

```text
https://claude.ai/code/new?repo=acme/web-gateway&mode=plan&q=Find%20why%20the%20deploy%20failed
```